**Q: Some of our services name a backup model explicitly for refusals and others use `"default"`. I'd like a single shared constant for the beta flag. Does one value cover both?**

Yes: `server-side-fallback-2026-07-01`. The Claude API's server-side `fallbacks` parameter, a beta feature that re-runs a declined request on another model within the same call, comes in two forms. The array form lists models, and the scalar form is `fallbacks: "default"`. The July value supports both, whereas `server-side-fallback-2026-06-01` handles only the array. With the Python SDK:

```python
response = client.beta.messages.create(
    model="claude-fable-5-2",
    max_tokens=16000,
    betas=["server-side-fallback-2026-07-01"],
    fallbacks=[{"model": "claude-opus-4-8"}],
    messages=[{"role": "user", "content": "..."}],
)
```

The same `betas` line works for the scalar form. The constant won't help on the Batches API, which rejects `fallbacks`.